To choose which firmware variant an M5Stack board gets, the user-facing control is `onboard.py --variant`; a flag called `detect.py --identify` does not exist. A suggested variant (Basic-16MB, Core2, CoreS3, Cardputer-Adv and others) still comes from `detect.py`, which checks the factory-test partition signature and/or runs an I2C scan once the UIFlow firmware is installed, and compares the result with `references/hardware_signatures.md`. That suggestion step is the Identify stage of the m5-onboard skill, shipped in Anthropic's cwc-makers plugin.